Some tool calls take a long time, and you may want an agent to carry on with its work and reply to user messages in the meantime. The Claude Managed Agents beta supports this through a feature called async tools. Your client's part is to respond to every call when the event for that call comes in. To turn the behavior on, pass `async_tools` when you create the session.